When a Zoom meeting has to be embedded inside your own app, a meeting link (`join_url` in Zoom's REST API) is not the tool that the Zoom plugin for Claude recommends. The same goes for a project that needs SDK-level control over the experience. The plugin, which is partner-built and lives in Anthropic's knowledge-work-plugins GitHub repository, has a meeting-links guide that assigns both of these needs to the Zoom Meeting SDK.